Satispay, the Italian payment network, relied on Claude for most of its code output, according to Anthropic's case study of the company. More than 75% of the code committed to Satispay's repositories each month was generated with Claude. The same case study put adoption of Claude Code, the AI coding tool installed on every Satispay engineering laptop, at above 90% of the company's engineers.